A game studio's bootstrap script prepares a bug-triage agent on a freshly installed self-hosted Claude Managed Agents server. Three steps fail: saving the agent that connects to the studio's tool server, starting a session with the game's code attached, and storing a secret that the agent's environment needs.

Each step uses a feature that is off until its server setting is configured:

| Feature | Blocked until setup |
| --- | --- |
| MCP servers | Saving an agent that names an MCP server |
| Git repositories | Creating a session with a `github_repository` resource |
| Environment variable credentials | Creating an `environment_variable` credential |

The developer sets up all three features on the server and then runs the script again. Doing the setup before creating agents avoids these failures on future installs.